**Q: One process, two workspaces on Claude Platform on AWS. There's only one env var for the workspace, so am I stuck?**

You aren't. `ANTHROPIC_AWS_WORKSPACE_ID` supplies the workspace ID when you pass none, and an ID given at client creation overrides it. Build one client for each workspace. In Python, where the two variables hold your workspace IDs:

```python
from anthropic import AnthropicAWS

staging = AnthropicAWS(workspace_id=staging_id)
production = AnthropicAWS(workspace_id=production_id)
```

The option's name depends on the SDK language:

| Language | Option |
| --- | --- |
| Python | `workspace_id` |
| TypeScript, PHP | `workspaceId` |
| Go | `WorkspaceID` |
| Java | `.workspaceId()` |
| C# | `AwsClientOptions.WorkspaceId` |
| Rust | `.workspace_id()` |

With no workspace ID from either place, the client fails with an error. The SDK client for Claude Platform on AWS is in beta.